On a shared build machine, a dental-appointment reminder bot's script can't open any flagged chat, although the same script with the same fresh token works on a colleague's laptop. The machine's shell profile exports credentials left over from other projects.

Those variables are worth clearing. On Claude Platform, a Safety Cases API message read (a request to read a flagged message) needs an access token for flagged messages. When a read returns 403, or every read returns 404, unset `ANTHROPIC_API_KEY` and `ANTHROPIC_AUTH_TOKEN` if they hold other credentials:

```bash
unset ANTHROPIC_API_KEY ANTHROPIC_AUTH_TOKEN
```

A 401 calls for a narrower step. It means the credential is invalid, expired, or revoked, so get a new access token and unset `ANTHROPIC_AUTH_TOKEN` if it still holds an old one:

```bash
unset ANTHROPIC_AUTH_TOKEN
```